**Would switching platforms get us out of beta?**

*So we prototyped Managed Agents webhooks on the Claude API, it went nicely, and now my manager is asking if moving to Claude Platform on AWS gives us a generally available version. I honestly don't know what to tell her.*

Tell her the status is identical either way. Claude Managed Agents webhooks, which notify your endpoint of major state changes so you don't need to poll, are offered on two platforms: the Claude API and Claude Platform on AWS. Each one carries them as beta. A move between the two wouldn't change that maturity level, and the required beta header listed for the feature is `managed-agents-2026-04-01`.